# Incident review (example): a `files.store` edit that emptied the file store

This example concerns a self-hosted Claude Managed Agents stack on Docker Compose. The Files API, which is in preview on self-hosted servers, lets clients upload a file once and show it to an agent by ID.

**Setup.** The host had the required 1 GiB of spare memory, and `compose.config.yaml` kept files in the stack's `files` volume:

```yaml
files:
  store: {backend: directory, directory: {path: /srv/files}}
```

**What happened.** An operator edited `files.store` and ran `docker compose down -v` to get a clean restart. That command deletes the `files` volume along with every file in it.

**Why the backup did not help.** The team backed up its database every night, but file contents live in the file store, and a database backup leaves them out. Nobody had backed up the store. The review also noted that the server doesn't encrypt file contents, so encryption of the store falls to the operator too.

**What the restart should have been.** Any change to `files.store` calls for this order:

1. Stop the clients.
2. From a separate terminal, confirm that no session is `running`.
3. Wait 1 minute longer than `CMA_SANDBOX_MAX_IDLE`, or 2 minutes if the variable isn't set, so that idle sandboxes save their memory store files.
4. Restart the two services:

```bash
docker compose stop sandbox
docker compose up -d --force-recreate cma-server sandbox
```

5. Keep clients stopped until the server's startup file store test has passed and `docker compose logs sandbox` shows `sessions get their files under /mnt/session`.

**Actions.** The team added the file store to its backups, encrypted it, and removed `down -v` from its restart notes.